Kwame is writing his first handler for a bot that follows weekly engineering standups on Zoom. He needs to know which notification tells him to connect, which tells him to stop, and which field identifies the call.

For Zoom Meetings, the RTMS webhooks reference in the partner-built Zoom plugin (anthropics/knowledge-work-plugins) gives the start event `meeting.rtms_started`, the stop event `meeting.rtms_stopped`, the payload ID `meeting_uuid` and the app type General App. The start event arrives when the RTMS stream is ready and looks like this:

```json
{
  "event": "meeting.rtms_started",
  "payload": {
    "account_id": "account_id",
    "object": {
      "meeting_id": "meeting_id",
      "meeting_uuid": "meeting_uuid",
      "host_id": "host_user_id",
      "rtms_stream_id": "stream_id",
      "server_urls": "wss://rtms-sjc1.zoom.us/...",
      "signature": "auth_signature"
    }
  }
}
```

Kwame reads `meeting_uuid` from `payload.object`; it is the meeting's unique identifier and is needed for the signature.